About 6.67 ms of sound fits in a 640-byte chunk when samples are 16-bit (2 bytes each) and the sample rate is 48000 Hz, since 640 / 2 / 48000 gives that value. A sender that pauses 6667 microseconds after each chunk is timed to those numbers. These are the settings used by the virtual microphone example in the Zoom plugin's Windows Meeting SDK skill, from anthropics/knowledge-work-plugins.

```cpp
// 640 bytes / 2 (16-bit) / 48000 Hz = ~6.67ms
std::this_thread::sleep_for(std::chrono::microseconds(6667));
```